Marta, a purchasing clerk, files a puzzling ticket. A vendor's catalog loads fine in the web pane of Claude Desktop on third-party (3P), and she can click around it herself, but Claude can't read the page or do anything on it. Her company's firewall allows only approved hosts.

Her symptom matches what the built-in browser does when its site safety check can't finish. If the app can't complete a check, the user can keep browsing the site, but Claude can't read or act on it. The check needs the host `releases.claude.com`, so the network administrator should allow `releases.claude.com` through the firewall. Allowing this host is one of the setup steps for the built-in browser, along with setting `builtinBrowserEnabled` to `true` and restarting the app. It can be missed because pages still display for the user.